On an offline or airgapped machine, a failed plugin marketplace refresh in Claude Code gains nothing from a re-clone, since the clone would run into the same failure. Claude Code can instead carry on with the checkout already on disk whenever the remote is unreachable or authentication to it fails. To get that behavior, give the environment variable `CLAUDE_CODE_PLUGIN_KEEP_MARKETPLACE_ON_FAILURE` the value `1`.

```json
{
  "env": {
    "CLAUDE_CODE_PLUGIN_KEEP_MARKETPLACE_ON_FAILURE": "1"
  }
}
```